**Q: How do I get my Bedrock Managed Agents session to write its results into an S3 bucket?**

Add an `s3_mount` entry to the `resources` array when you create the session (`POST /anthropic/v1/sessions` on Amazon Bedrock, beta). It mounts an S3 folder into the sandbox. Setting `mount_as` to `"read_write"` makes the folder writable, and `is_output: true` marks it as the place for finished work.

```json
"resources": [
  {
    "type": "s3_mount",
    "s3_uri": "s3://acme-agents/outputs/{session_id}/",
    "region": "us-east-1",
    "mount_path": "/mnt/outputs",
    "mount_as": "read_write",
    "is_output": true,
    "description": "The finished claim report"
  }
]
```

Resources cannot be changed after the session is created. If the request also has `initial_events`, the session is created even when the sandbox does not start, and `session.error` events report a failed mount.